**Three shapes for commands that lean on bundled files**

A site reliability engineer is planning a Claude Code plugin that must deploy to different environments, produce uniform docs, and run a build pipeline. The plugin-dev command-development skill describes a plugin command pattern for each job, all using `${CLAUDE_PLUGIN_ROOT}`, the variable holding the plugin's absolute path.

The configuration-based pattern lets the first argument select a config file: `@${CLAUDE_PLUGIN_ROOT}/config/$1-deploy.json`. The template-based pattern loads `@${CLAUDE_PLUGIN_ROOT}/templates/docs.md` and asks Claude to generate documentation for `$1` following the template structure. The multi-script pattern runs several scripts inline and then asks for a status report:

```markdown
---
description: Complete build workflow
allowed-tools: Bash(*)
---

Build: !`bash ${CLAUDE_PLUGIN_ROOT}/scripts/build.sh`
Test: !`bash ${CLAUDE_PLUGIN_ROOT}/scripts/test.sh`
Package: !`bash ${CLAUDE_PLUGIN_ROOT}/scripts/package.sh`

Review outputs and report workflow status.
```

More detailed patterns are in the skill's `references/plugin-features-reference.md`.